**We have one shared function returning `anthropic.MessageNewParams`, and I hoped to use it for both live calls and Claude batches. How much rewriting am I facing?**

You need a second builder, though a similar-looking one. In the Go SDK, the `Params` field of a Message Batches API request is typed `anthropic.MessageBatchNewParamsRequestParams`, so the `anthropic.MessageNewParams` value from your function can't be assigned to it. Most fields are the same in both types, which keeps the rewrite small:

```go
Params: anthropic.MessageBatchNewParamsRequestParams{
    Model:     "claude-opus-5-6",
    MaxTokens: 16000,
    Messages: []anthropic.MessageParam{
        anthropic.NewUserMessage(anthropic.NewTextBlock("Summarize climate change impacts")),
    },
},
```

`Messages` is still a `[]anthropic.MessageParam`, so any helper of yours that produces that slice can feed the batch builder. Since most fields match but not all, check each one you set as you copy it across.